**Worked example: daily usage per user and model**

An administrator on a Claude Enterprise plan maintains a job built on the legacy report `GET /v1/organizations/analytics/user_usage_report` and wants two days of usage, split by day and model. The key has the `read:analytics` scope. A new integration would use `GET /v1/organizations/analytics/usage`.

```bash
curl -G https://api.anthropic.com/v1/organizations/analytics/user_usage_report \
    -H "Authorization: Bearer $ANTHROPIC_API_KEY" \
    -d 'starting_at=2026-09-01T00:00:00Z' \
    -d 'ending_at=2026-09-03T00:00:00Z' \
    -d 'bucket_width=1d' \
    -d 'group_by[]=model'
```

**Row count.** A plain query returns one row per user. Here both `bucket_width` and `group_by[]` split the usage, so the same `actor`, always a `user_actor`, can appear several times in `data`. Rows are ranked by `order_by` in the `order` direction, and the default metric is `total_tokens`, the count across all token types.

**Time fields.** A first-day row covers the UTC bucket from `starting_at` at midnight on September 1 (inclusive) to `ending_at` one `bucket_width` later (exclusive), both as RFC 3339 timestamps. Dropping `bucket_width` would make both null and aggregate the requested range, with its start and end each rounded down to the hour.

**Dimensions.** `model` now holds a name such as `claude-opus-5-5`, or null for usage not tied to a specific model, such as code execution or some flat fees. `context_window` (`0-200k` or `200k-1M`), `inference_geo` (`global` or `us`) and `speed` (`fast` or `standard`) are null because they were not grouped. Even when grouped, the tier can be null where none exists, as with code execution, and the region can be null where it is unset, on the rows that `inference_geos[]=not_available` matches.

**Metrics.** Each row also reports `uncached_input_tokens`, `cache_creation`, `cache_read_input_tokens`, `output_tokens`, `server_tool_use.web_search_requests` and `requests`. The nullable `requests` counts API requests, except for sandbox or code-execution events, where it counts execution spans and the rows surface with `product: null`.